**Finding which claims need evidence and who holds it**

A claim such as "Saves 5 hours per week" needs a study or customer data with a disclosed sample behind it, and someone has to provide that. One skill in Anthropic's claude-for-legal repository points out which claims require such support and who has the data, but producing the substantiation is outside its job. The skill is marketing-claims-review, in the product-legal plugin.